Administrators taking Claude Academy's Claude Enterprise deployment course have one place to record their rollout plan as each lesson adds to it. That includes the output of the intake questionnaire, which can be copied across once it has flagged the decisions that need extra attention. The plan is offered as a fillable PDF or, with the same content, as an editable Word file. The course calls this document the work-along companion.